**I thought a migrated project would remember everything. Does project memory carry over when Claude Desktop moves from a cloud provider to Claude Enterprise?**

Only if Anthropic has turned on memory migration for your organization. Where it is on, both memory and project memory are copied word for word onto the same computer. Where it is off, project memory isn't migrated: the project arrives, but it starts without the memory that Claude kept for it in Claude (third-party), the Claude Desktop app on your cloud provider. You can't recover it through the import screen either, because **Notes from Cowork** in **Settings > Privacy > Import** doesn't include project memory in that case.